`MCP_ALLOW_DEFAULT_CONNECTION=1` lets the experimental `mcpdo` client fall back to the most recently used connection even when stdin is not a TTY. By default, a command that omits the connection name gets that fallback only on an interactive TTY. From a script or an agent, an unqualified command is an error, which keeps a background job from acting on whichever Model Context Protocol (MCP) server was used last.